Alexa+, from Amazon, is powered in part by Anthropic's Claude models. Anthropic announced that Claude models are helping power Alexa+ and described the collaboration as one piece of its ongoing partnership with Amazon. The aim of that partnership, in Anthropic's words, is "to deliver advanced AI technology to businesses and consumers around the world."